Cycle detection and exclusion of outside dependencies were checked for three languages in a sandbox on 2026-06-10, as part of script verification for Anthropic's Claude Code Migration Kit. A fixture with a quoted-include header cycle was caught, system headers left out, by `depmap_c.py`. A fixture cycling through import, export-from and require was caught deterministically, without bare specifiers, by `depmap_ts.mjs`. A 3-file relative-import cycle came out as a single batch, with externals dropped and output byte-identical from run to run, under `depmap_python.py`.